**Worked Example: From a Request to a Reading Path**

Suppose a developer who has installed the Zoom plugin for Claude writes, "Help me set up an android video session in my app." The request contains the words "android video session", one of four trigger phrases in the frontmatter (the metadata header) of the plugin's `zoom-video-sdk-android` skill. The other three are "video sdk android", "zoom video android", and "android custom video". That same header carries the line `user-invocable: false`.

The project fits the skill's purpose, since the skill addresses the Zoom Video SDK for Android native apps and is meant for apps with custom real-time video sessions.

The developer's goal is joining a session, and the skill's "Start Here" list has a file on that pattern in fourth place: `examples/session-join-pattern.md`. Three files precede it, namely `android.md`, `concepts/lifecycle-workflow.md`, and `concepts/architecture.md`. After the example comes `scenarios/high-level-scenarios.md` in fifth place.

Positions six through eight are references. `references/android-reference-map.md` is the Android reference map, `references/environment-variables.md` is the entry on environment variables, and `references/versioning-and-compatibility.md` deals with versions and compatibility. If the session then fails to work, the ninth entry, `troubleshooting/common-issues.md`, closes the list with troubleshooting of common issues.